**Q: How do I scaffold the project for the Kotlin MCP client? Command line or IDE?**

Either works for the Kotlin client in the Model Context Protocol (MCP) "Build an MCP client" tutorial. From the command line on macOS or Linux, create a directory and initialize it with Gradle:

```bash
mkdir kotlin-mcp-client
cd kotlin-mcp-client
gradle init
```

In Windows PowerShell, use `md kotlin-mcp-client` in place of the `mkdir` line and run the other two commands unchanged. When `gradle init` asks, pick **Application** as the project type and **Kotlin** as the programming language. If you prefer an IDE, the IntelliJ IDEA project wizard can create the Kotlin application for you. With either route, the next step is to replace the contents of `build.gradle.kts` with the tutorial's build configuration.